**Resending a failed project tags request safely**

Repeating a project tags `POST` to the Claude Admin API (beta) is safe after a `503`: even if the first attempt already applied the change, the second one ends in the same state. Any `503` calls for a resend. One retry case involves a stated wait, where the `retry-after` header gives a number of seconds to pause before resending, and that is the `429` error.